Between the request in which a long Claude response stops and the request that continues it, the application keeps the value needed to resume. That value is the resumption token. Because it stays with the client, pausing doesn't add any retention under zero data retention (ZDR). This is how the Resumable Messages beta on the Messages API handles a pause, while each model remains subject to its own data retention requirements.